Zero expenses in a QuickBooks summary do not necessarily mean that a business spent nothing. Real expense rows can be present while the summary total still reads zero, a fault that Anthropic attributes to the QuickBooks profit and loss (P&L) summary. The caution, along with the advice "Total the rows, or use the detail call," is written into cash-flow-snapshot, the cash forecasting skill of the Small Business plugin in anthropics/knowledge-work-plugins.